**A self-hosted memory directory that stops syncing**

One reason a memory store directory under `/mnt/memory/` fails to sync in a self-hosted Claude Managed Agents sandbox is a deleted or modified marker file. The SDK worker, `EnvironmentWorker` in Python, TypeScript or Go, declines to sync any store directory that lacks an intact marker. Scripts that clean or rewrite files in these directories should therefore skip it. Each store directory has one, named `.anthropic-memory-store`.